**No stored copy, early timing, and other reasons a flagged message is out of reach**

Reading a flagged message that has no stored copy can end in no content or in a 404. That holds for the Safety Cases API on Claude Models on Google Cloud (Anthropic managed) and Claude Platform on AWS. Timing matters there too: the message may predate the workspace's use of its safety data bucket, or predate the availability of message reads on the platform. Being sent with a user profile, appearing in no Safety Case, having expired, or no longer being flagged are further possible causes of a lasting 404.